**Q: Our CI builds got slower and hungrier for memory after we pulled in Anthropic's Rust crate. We only call `client.messages().create`. Is there anything we can trim?**

Yes, turn off the `managed-agents` feature. The `anthropic` crate (public beta) enables it by default, and it compiles in the Managed Agents methods of `client.beta()`: `agents`, `sessions`, `environments`, `deployments`, `deployment_runs`, `vaults`, `memory_stores`, `dreams` and `tunnels`. Building without it takes less time and less memory.

Because it is a default feature, you disable the defaults and list the other two again:

```sh
cargo add anthropic --no-default-features --features rustls,log
```

This keeps `rustls` (TLS for the default HTTP client) and `log`. Those nine Managed Agents methods are unavailable in such a build, so enable `managed-agents` again if you later need them.